Somewhere in three years of NotePlan notes, a doctoral student in geology wrote down a remark about a rock sample, and he cannot remember which note holds it. He recalls only a phrase, and opening files one at a time would take all afternoon.

The Noteplan plugin in the Claude marketplace addresses this kind of hunt. It is an MCP server, meaning that it supplies a set of tools, and it works with the NotePlan app on macOS. Its listing claims that it can "Search across all notes with full-text and property filters." The scope is every note, so he does not need to know the right one in advance. Full-text filtering suits the phrase he remembers, while property filters give a second way to narrow results. The listed tools include `noteplan_search` and `noteplan_filters`.